**Create in AWS: three options and when to skip them**

**Create in AWS**, a step in the Claude Console's **Connect storage** dialog for Enterprise Frontier Safeguards (EFS, beta), offers **CloudFormation**, **Terraform**, and **Your own tooling**. Anyone who has already run this step's file can move directly to **Test setup**. Clicking **Test setup** has Anthropic check the Amazon S3 bucket, its key, and the roles for Sealed Safety Data, and it lists anything to fix. Selecting the bucket for workspaces comes after the test passes.